**Q: My project lives on GitLab. Any way at all to get it into a Claude Code cloud session?**

Yes, with one catch. Set `CCR_FORCE_BUNDLE=1` and Claude Code sends the repository to the cloud session as a local bundle:

```bash
export CCR_FORCE_BUNDLE=1
```

From the terminal, cloud sessions are started with `claude --cloud`. The bundle route works for GitLab, Bitbucket and other non-GitHub repositories. The catch is that the session can't push its results back to your GitLab remote, so don't plan on branches appearing there. Pull request creation requires GitHub, as does cloning in Anthropic-hosted environments, which is why a bundle is the way to bring a non-GitHub repository in.